"Do we need to wrap this in a loop with a sleep?" asks a code reviewer on a pet-adoption site, pointing at the Python call that has Claude write each animal's bio. The author had seen a dropped connection once and a 429 response another time.

The Anthropic Python SDK for the Claude API already handles both cases. It automatically retries connection errors and HTTP responses with status 408, 409, 429, or 500 and above. The retries use exponential backoff, meaning the wait grows between attempts, and the default is 2 retries. A plain client has this behavior with no extra code:

```python
import anthropic

client = anthropic.Anthropic()  # 2 retries by default
```

A hand-written sleep loop would sit on top of retries the SDK is making anyway. If two are too few for the bios, `max_retries` changes the count.